A company may already have access to a limited beta through an existing Anthropic organization and expect to use it through Google Cloud as well. That existing access isn't sufficient on Claude Models on Google Cloud (Anthropic managed), where setup produces a distinct Anthropic organization. For any beta feature that is open only to selected organizations, the access has to be held by the organization that setup created.